Google Cloud (Anthropic managed) exposes the beta Update a Credential endpoint, which modifies a credential stored in a vault, on the host `claude.googleapis.com`. Its URL has two parts. First come the project, the `global` location and the workspace ID, ending in `/invoke`. The usual `/v1/vaults/...` path of the Claude API follows. Requests include `anthropic-beta: managed-agents-2026-04-01`.

```
https://claude.googleapis.com/v1/projects/$ANTHROPIC_GOOGLE_CLOUD_PROJECT/locations/global/workspaces/$ANTHROPIC_GOOGLE_CLOUD_WORKSPACE_ID/invoke/v1/vaults/$VAULT_ID/credentials/$CREDENTIAL_ID
```